# Reviewer questions about Claude Desktop on Claude for Government

**Can Claude take over a user's mouse and keyboard?**
No. That feature is computer use, where Claude sees the screen and controls both, and Claude Desktop on Claude for Government doesn't offer it.

**Are the browser features included?**
Neither the built-in browser nor Claude in Chrome is available. In Code, the software development mode, Claude can still preview an app from a local development server.

**Our staff want to analyze spreadsheets. Must we make Cowork available?**
Cowork, the mode for longer tasks with a local workspace folder, is not required for this. In Chat, the mode for simple conversations, Claude opens certain attachment types such as Excel and PowerPoint by running code in the sandbox, a dedicated virtual machine on the user's device. The feature name to look for is **Advanced file analysis in Chat**.

**What happens to a spreadsheet once someone attaches it?**
A file attached individually is placed in a per-conversation uploads directory, by copy or by hard link, and is mounted read-only. One caveat applies on filesystems that hard-link: if someone edits the original while the conversation is still open, the conversation may see those edits.

**Where do we get formal evidence for our assessment?**
Request access through the Anthropic Trust Center, trust.anthropic.com. Its assurance materials include the SOC 2 Type 2 report, the penetration testing summary, and the security architecture overview, which is the document to request for the detailed threat model and isolation design.